Fallback credit tokens follow a special binding rule on some platforms. On Amazon Bedrock, including bedrock-runtime, and on Claude Models on Google Cloud (Google managed), there are no workspaces, so the token is bound to the caller identity. Fallback credit, which cuts the cache cost of retrying a refused Claude request on another model, is in beta on those platforms. It is also in beta on the Claude API, Claude Platform on AWS, Claude Models on Google Cloud (Anthropic managed) and Microsoft Foundry.